To learn whether a Python file still parses after Claude changed it with the Claude API's text editor tool, open it in `"rb"` mode and pass its contents to `ast.parse`. Success yields "Syntax check passed", a file not ending in `.py` yields "No checks defined for this file type", and any of three caught exception types yields "Verification failed" followed by the error. The Python function `verify_changes` implements this:

```python
def verify_changes(file_path):
    try:
        if file_path.endswith(".py"):
            with open(file_path, "rb") as f:
                ast.parse(f.read(), file_path)
            return "Syntax check passed"
        return "No checks defined for this file type"
    except (OSError, SyntaxError, ValueError) as e:
        return f"Verification failed: {e}"
```